**The style guide that agents started editing**

A greeting-card publisher keeps its house style notes in a memory store that agents should only read. An internal script sets that permission with a number, a shortcut from the first prototype. After an upgrade of self-hosted Claude Managed Agents from 0.16.0 to 0.20.0, the notes begin changing.

The numbers for a memory store's `access` field swapped meanings in releases after 0.16.0. A client that still sends a number gets the other permission, and no error reveals the switch. A store meant for reading becomes writable, and one meant for writing becomes read-only.

The script should send the named values, `read_only` or `read_write`. For the style notes, that means:

```json
{ "access": "read_only" }
```

Every client that sets `access` numerically needs the same change when upgrading from 0.16.0 or earlier.